A print-shop owner who codes in Python wants her server to ask customers for a colour, an email address and contact details, without writing a schema by hand for each question.

fastmcp offers a shortcut for elicitation, the MCP (Model Context Protocol) feature that shows users a native form during a tool call. As the `build-mcp-server` skill in Anthropic's `mcp-server-dev` plugin shows, `ctx.elicit()` takes a `response_type` argument. It accepts primitives, a `list[str]` that becomes an enum, a dataclass, a TypedDict or a Pydantic BaseModel. All must be flat, in line with elicitation's flat-object limit.

```python
await ctx.elicit("Pick a color", response_type=["red", "green", "blue"])  # enum
await ctx.elicit("Enter email", response_type=str)                         # string
await ctx.elicit("Confirm?", response_type=bool)                           # boolean

@dataclass
class ContactInfo:
    name: str
    email: str
await ctx.elicit("Contact details", response_type=ContactInfo)             # flat dataclass
```